Permission policies, under which a tool call can pause for approval, are not available for custom tools in every release of the TypeScript SDK for Claude Managed Agents. They first appeared in version 1.19.0 of `@anthropic-ai/sdk`. That release is therefore the minimum for the reference custom tool loop; a project on an older version has to upgrade before using the loop.